**Once the AI Governance plugin finishes interviewing me, where do my answers end up, and can I change them later?**

The cold-start-interview skill of the AI Governance plugin (ai-governance-legal, in Anthropic's claude-for-legal repository) has Claude write its results into a Markdown template titled "AI Governance Practice Profile". The profile records the date the interview wrote it, and its opening note tells you to "Edit this file directly." Small corrections therefore need no special tooling: you open the file and change the text. If you would rather regenerate the whole profile by going through the interview again, run the command printed at the bottom of the template:

```
/ai-governance-legal:cold-start-interview --redo
```